Thinking titles and progress updates are two ways to show a status line in an app built on the Claude API. Thinking titles supply a short status while Claude thinks, meaning while it reasons before answering. Progress updates apply during tool use. They are short notes that Claude writes between tool calls about what it found and what comes next, and an app can display them as a status line while the reasoning stays hidden.